Speeds up to 2.5x faster are available from Claude Opus 5.5 for developers willing to pay twice the standard price. Anthropic offers this trade of cost for speed on the Claude Platform under the name fast mode. The price multiplier is 2x standard pricing, while the speed gain is given as a maximum and not as a fixed amount.